The Expedia plugin for Claude covers trip planning inside Claude, and booking happens on Expedia. When users are ready to book, they continue to Expedia to do it. There they earn Expedia One Key rewards on eligible bookings; the rewards are tied to that eligibility condition. Travelers in the US are currently the ones who can use the plugin.